Volunteers at a community garden want a plot-allocation helper that logs each calculation in its own format. Setting up the Go project, the developer has two doubts: whether tools require a beta client, and whether later requests can carry only the newest message.

Custom logging suits the Claude Go SDK's manual tool loop, and its sample settles both. It imports the v2 module and uses the non-beta `client.Messages.New`:

```go
import "github.com/anthropics/anthropic-sdk-go/v2"

resp, err := client.Messages.New(context.Background(), anthropic.MessageNewParams{
    Model:     "claude-opus-5-6",
    MaxTokens: 16000,
    Messages:  messages,
    Tools:     tools,
})
```

This call sits inside the `for` loop, with `client` created by `anthropic.NewClient()`. Every request sends the full accumulated `messages` history, including Claude's earlier replies and the tool results, along with the same `tools` slice as the first request.